On its author's laptop, a gardening-advice bot answers questions without a key appearing anywhere in its Java code. Copied into a fresh container, the same program gets a 401 error on its first request to Claude.

```java
AnthropicClient client = AnthropicOkHttpClient.fromEnv();
```

An Anthropic Java SDK client must have a credential to call the Claude API, and a 401 is what the API returns when there is none. The laptop worked because its owner had signed in with the CLI, and `fromEnv()` can find a credential from a CLI sign-in. It can also find one from Workload Identity Federation. For that reason, setting `apiKey` or `authToken` explicitly is optional.

The container has none of these, so it needs one supplied. The author can set up Workload Identity Federation for it or provide `ANTHROPIC_API_KEY` as an environment variable, and the line above stays unchanged.